**A Claude Managed Agents session ran out of budget halfway through a migration. Once I update the budget, do I also send a message to wake it?**

No extra message is needed. A Claude Managed Agents (beta) session that paused on reaching its cap resumes the work automatically after either kind of budget update. The first kind sets a new `max_list_cost`, which is the cap, expressed in cents ("500" is $5). That value has to be strictly greater than the list cost the session has consumed so far. The second kind removes the budget by sending `"budget": null`. Removal can't be reversed, because the session will never accept a budget again. If the migration should stay under some limit, raise the cap instead of removing it.